dd-meeting-prep, Anthropic's private-equity skill for due diligence meetings, opens with a Meeting Context step in which Claude asks the user for five things. The meeting type can be a management presentation, expert call, customer reference, advisor check-in or site visit. Attendees are the people coming from the target company or a third party. The topic focus is either a full business overview or one workstream: financial, commercial, operational or tech. Claude also asks what is already known from prior meetings, the CIM (confidential information memorandum) and data room findings, and which key concerns the user wants to probe.